**Where each supporting file of an Agent Skill goes**

A multi-file Agent Skill often needs somewhere to keep material beyond its SKILL.md, and the agent skills open standard suggests a place for each kind. Images, templates and other data files belong in `assets/`. Extra documentation goes into `references/`. Code meant to be executed sits in `scripts/`. The standard offers this layout as a suggested way to organize the skill directory.